A developer maintains a meal-planning app whose backend calls Claude Sonnet 4.6 through the Claude API. Years of habit have left a fixed allowance of reasoning tokens in every request, and nothing has failed, so she wonders whether cleanup is worth a ticket.

It is. That fixed allowance is extended thinking: `thinking.type` is `"enabled"` and `budget_tokens` holds the number. On Claude Opus 4.6 and Claude Sonnet 4.6 such requests still succeed, but extended thinking is deprecated on both models, and they should migrate to adaptive thinking, in which Claude thinks when the request calls for it and `output_config.effort` sets the depth.

In the Python SDK she changes these arguments of `client.messages.create`:

```python
# deprecated on Claude Opus 4.6 and Claude Sonnet 4.6
thinking={"type": "enabled", "budget_tokens": 10000},

# replacement
thinking={"type": "adaptive"},
output_config={"effort": "high"},
```

The level `"high"` is an example; her own evaluations should decide it.